# Design Note: A Client for the Session Thread Event Stream

**Scope.** This note describes a chat interface that consumes Stream Session Thread Events, the Managed Agents beta endpoint of the Claude API at `GET /v1/sessions/{session_id}/threads/{thread_id}/stream`.

**Event dispatch.** The endpoint returns `BetaManagedAgentsStreamSessionThreadEvents`, a server-sent event that takes one of 44 forms. User messages (`BetaManagedAgentsUserMessageEvent`), user interrupts (`BetaManagedAgentsUserInterruptEvent`) and user tool confirmations (`BetaManagedAgentsUserToolConfirmationEvent`) are among them. Our client handles the types that the interface displays and skips the others without failing.

**Previews.** We set the optional `event_deltas[]` query parameter, whose items are `BetaManagedAgentsDeltaType` values, to `agent.message`. As a result, our connection also receives `event_start` and `event_delta` while a message is being produced, earlier than the message event itself.

**Draft and record are separate.** Because deltas are best-effort, preview text goes into a temporary draft and never into the saved transcript. The transcript is written from final events, each of which carries its complete content.

**Two ways for a draft to close.**

1. The final event arrives. The client discards the draft and shows the event's content.
2. The model request ends early from an error or an interrupt. No final event is produced in this case, and the request's terminal `span.model_request_end` closes the preview. The client then stops updating the draft and marks it as unfinished.

**Rejected alternative.** Closing drafts only on a final event was simpler, but any interrupted or failed model request would have left a draft open with nothing to end it.